**Choosing where a short-lived reminder goes**

Two questions settle how to remind Claude of something for one turn on the Claude API. First, does the model accept system messages? If it doesn't, the reminder becomes a text block in the user message. Second, is the beta header `mid-conversation-system-clear-at-2026-08-21` being sent? If it isn't, append a plain system message and leave it there, knowing that it never clears and that repeated ones accumulate. With two yes answers, use a turn-scoped system message, which the API clears at the next user message.